**Repository skills in `.claude/skills` become agent instructions**

`.claude/skills` in a Git repository gained weight in self-hosted Claude Managed Agents 0.20.0, which tells agents to follow the skills stored there. This matters for any deployment whose sessions use Git repositories. Someone able to commit to that directory can shape what an agent is told to follow, so check who can commit before you upgrade.